**The user named a score that speed changes must hold**

While planning to speed up a Claude API app, a user stated what quality level the faster version has to reach. During the eval hill-climb, candidates are judged against that stated level, not by whether they stay within noise of the baseline. Had the user named nothing, both standards would be identical. The set-aside tasks and the final re-run from the latency optimization remain in force too. The stated level is the latency optimization's quality bar.